**Q: Dropping Claude Sonnet 5 to `medium` sounds like a big downgrade. Is there any reference point for how good it is?**

There is one: Claude Sonnet 5 at `medium` effort is comparable to Claude Sonnet 4.6 at `high` effort. Effort is the Messages API control for how many tokens Claude spends on a response. Sonnet 5 defaults to `high` on the Claude API and Claude Code, and `medium` is the cost-saving step down from that default. To take the step in Python, pass the level in `output_config`:

```python
client = anthropic.Anthropic()

response = client.messages.create(
    model="claude-sonnet-5",
    max_tokens=4096,
    messages=[{"role": "user", "content": "Compare REST and GraphQL for a mobile backend"}],
    output_config={"effort": "medium"},
)
```